A solo developer maintains a command-line helper that answers questions about a large open-source project, sending the full contributor guide to Claude each time. She wants cheaper repeat calls but would rather not restructure her strings or decide which piece of the request to mark.

Automatic caching, the recommended way to use prompt caching in the Claude API, needs one extra argument. Passing `cache_control={"type": "ephemeral"}` at the top level of `client.messages.create`, beside `model`, `max_tokens`, `system` and `messages`, caches the last cacheable block in the request. No individual content block has to be annotated, and `system` can remain a plain string.

```python
import anthropic

client = anthropic.Anthropic()
response = client.messages.create(
    model="claude-opus-5-6",
    max_tokens=16000,
    cache_control={"type": "ephemeral"},
    system=contributor_guide,
    messages=[{"role": "user", "content": "How are releases tagged?"}]
)
```

Caching matches on the prefix, so a byte change in the guide invalidates everything after that point.